# Troubleshooting: a 400 error after sending `user.define_outcome` on Amazon Bedrock

**Symptom.** A request that sends `user.define_outcome` to a Managed Agents session on Amazon Bedrock (beta) fails with status 400. When the error includes details, `error.details.error_code` is `feature_unsupported_on_platform`.

**Cause.** Amazon Bedrock does not support outcomes, so the request is rejected because of the event type itself.

**Why it looks supported.** The response schema of `GET /anthropic/v1/sessions/{session_id}/events` still defines a stored form of the event, with these fields:

- `rubric` says how to grade the outcome, and it is either a file rubric or a text rubric.
- `max_iterations` counts the evaluate-then-revise cycles allowed before giving up. It is null if the input event did not set one.
- `outcome_id` is an `outc_` ID that the server generates. The `span.outcome_evaluation_*` events and the session's `outcome_evaluations` list refer to it.
- `processed_at` holds the arrival time while the outcome waits, and later the time at which the server processed the event.

**Fix.** Remove `user.define_outcome` from requests to Bedrock sessions.

**A type that is easy to confuse with it.** The same event list contains `system.message`, a mid-conversation system message. Its content is appended to the session as a `role: "system"` turn, and it has no rubric or iteration count. Only text is allowed: each block has `type: "text"` and a `text` value of at least 1 character. Its timestamp also works differently from the outcome event's, because `processed_at` is left out entirely while a system message is queued.